**Trace citations in a proposed prompt change**

Trace citations are the analyzer's evidence for an edit. In eval hill-climbing on a Claude-powered app, the analyzer reads failing transcripts from the train split and proposes what to change, and each proposal points to the traces that motivated it. The edit itself describes the behavior that went wrong. It does not paste the content of the failed cases into the prompt.